Picture a script that has a folder of product descriptions for Claude to summarize. It can write the requests in a dedicated request format, submit them to endpoints made for this purpose, and afterward poll the Claude API for the results. The format is the batch request format, the endpoints are the batch API endpoints, and the workflow as a whole is called batch processing.